One operating company, formed in one state and qualified to do business in two others, keeps confusing an assistant corporate secretary's spreadsheet, which has a single row per company. He needs a separate place for each registration. In the tracker kept by the entity-compliance skill of Anthropic's claude-for-legal corporate-legal plugin, every entity has a list of jurisdiction entries:

```yaml
jurisdictions:
  - state: "[state]"
    qualification: "[domestic / foreign]"
    qualified_date: "[date or null]"
    agent_managed: false
    local_agent: "[name or null]"
    filings:
      - type: "[Annual Report / Franchise Tax / Statement of Information / Biennial Statement / other]"
```

His company would get three entries, each marked `domestic` or `foreign` under `qualification`, with its own `qualified_date` and its own list of `filings`. The `agent_managed` field is false by default and is set to true for international entities where a local agent handles compliance; `local_agent` holds that agent's name, or null.